Weekly, monthly or yearly billing can be left to GoHighLevel, which sends such an invoice on its own once it has been set up. Creating that schedule, viewing the repeating invoices already in place and ending one are all handled from Claude, each after approval, by MakeBox's Invoices & Payments for GoHighLevel plugin. The skill for these tasks is `set-recurring-invoices`.